**A newcomer building a login form asks**

*My form already has a row of sign-in choices. Does Claude need its own screen? Also, I can't tell what governs my use of the Claude branding there.*

Keep it on the same screen. The button for signing in with Claude, part of Claude Platform OAuth (beta), goes next to your application's other sign-in options, so add it to the row that you already have.

How you may use the Claude name and logo on that button is set out in the Linked Identity Terms, at https://www.anthropic.com/legal/linked-identity-terms. Read them before you publish the page. Note as well that Claude Platform OAuth is prerelease software that can change during the beta and might not be suitable for production use.